# Main agents and sub-agents in the Claude Agent SDK

The Claude Agent SDK for Python distinguishes two kinds of agent. The main agent is the one you talk to. Sub-agents are its workers: each is spun up when needed, runs to completion, hands back a single answer and is then discarded.

You, the developer, define both kinds, but with different objects. The main agent's configuration goes in `ClaudeAgentOptions`, and a sub-agent is described with `AgentDefinition`. Invocation is where the roles separate. Your code starts the main agent by calling `client.query()`. A sub-agent is started by the main agent itself, through the `Task` tool:

```
Task(subagent_type="...", prompt="...")
```

Context differs as well. The main agent works in the context window you are watching and sees the conversation history. A sub-agent receives a separate, isolated context window, and none of that history reaches it. The `prompt` passed to `Task` is all it sees, so any detail from the conversation that the worker needs has to be included in that prompt.

The two kinds of agent need not share a model. Sub-agents can be given a different one from the main agent, and Anthropic's Agent SDK workshop does this in its starter sub-agent configs, every one of which uses `"haiku"`. The workshop describes `claude-haiku-4-5` as its fastest option and a good fit for sub-agents.

This delegation pattern belongs to the SDK. The raw Messages API has no `Task` tool and no `AgentDefinition`, so a developer working at that level has to construct sub-agents from scratch.